The `inference_geo` field of Claude Managed Agents, which pins where an agent's model requests are served, rides the standard Managed Agents beta header, `managed-agents-2026-04-01`. In Python, the typed field requires version 0.121.0 or later of the `anthropic` SDK. A setup that meets both requirements looks like this:

```python
# pip install -U "anthropic>=0.121.0"
import anthropic

BETAS = ["managed-agents-2026-04-01"]
client = anthropic.Anthropic()
```

Each Managed Agents call then passes `betas=BETAS`.